**Writing a test stub for `https://auth.claude.com/v1/oauth/par`. What does a successful response look like, and how long is the result good for?**

Your stub should return HTTP 201 with a JSON body of this shape:

```json
{
  "request_uri": "urn:ietf:params:oauth:request_uri:EXAMPLE",
  "expires_in": 600
}
```

That is what `auth.claude.com` sends after a successful pushed authorization request, the call in which your back end submits the values for signing a user in with Claude. The `request_uri` is the short-lived reference that the browser carries together with your client ID, and it's valid for 600 seconds, which is ten minutes. Because signing in with Claude is a Beta Service whose endpoints and behavior can change, recheck the stub against the real service from time to time.